**Worked example: taking one post from idea to launch with the Ordinal connector for Claude**

Suppose a marketer on a B2B team uses Ordinal, a social media platform, and has added its connector to Claude. She wants to announce a product webinar.

*Step 1: capture the idea.* She asks Claude to save the webinar announcement as an idea and to search the content calendar for related posts. Capturing ideas and searching the calendar are both listed capabilities, and the tool list includes `ordinal_create_idea` and `ordinal_manage_idea`.

*Step 2: draft and schedule.* She has Claude draft a LinkedIn post with an image from her computer and schedule it. Images and video can be uploaded from a computer or from a URL. The same capability extends to X, Instagram, TikTok and YouTube Shorts posts. The related tools are `ordinal_create_post`, `ordinal_create_upload` and `ordinal_get_upload`.

*Step 3: organize and review.* A label keeps the post organized (`ordinal_manage_labels`). After some edits, she reviews the post's version history, for which the connector offers `ordinal_list_post_versions` and `ordinal_get_post_version_content`.

*Step 4: get sign-off.* Claude requests an approval, leaves a comment for the team, and later checks where the approval stands. The matching tools are `ordinal_manage_approvals`, `ordinal_manage_comments` and `ordinal_list_approvals`.

*Step 5: line up the team.* Finally, she sets up team engagement, meaning likes, comments and reposts scheduled from teammates' profiles for when the post goes live. The connector lists `ordinal_manage_engagements` and `ordinal_list_engagements` for this area.